**The appended system message as a cache-preserving change**

`{"role": "system"}` marks a mid-conversation system message, an entry added to `messages` in the Claude Messages API after a conversation has begun. It carries a change to instructions or tools while `tools` and the top-level system prompt stay exactly as they were first sent. Since the opening of the prompt is untouched, the prefix stored by prompt caching still matches on the next request. The technique is limited to models that support mid-conversation system messages, and Claude Sonnet 5 is not one of them.